Digging through two years of commits to find which change caused each outage is how Rafael, a site reliability engineer, planned to benchmark automated review. He had matched four incidents by lunch.

Claude Code's `/eval-builder` (public beta, v2.1.346 or later, Claude subscription) does that search. It builds a test set, which is a list of past pull requests to run `/code-review` on. Some introduced a bug that was later fixed. The others are healthy, meaning they have no known bug.

Rafael runs `/eval-builder` at the repository root and tells Claude where his team records incidents. A team without such records can have Claude use Git history alone. Claude finds up to three pull requests that introduced a bug, plus similar healthy ones, and Rafael checks them before saving. He can have Claude add more pull requests afterward.